Which goes first when money or time runs short in a measured latency search on the Claude API, a change or a model configuration? A change does. The search holds on to changes with the biggest measured effects and to any that moved the second wait (the additional latency measure). If that isn't enough, it trims the model, effort and thinking configurations, preserving the best for each final result, one at no more than today's cost and one within the cost limit. This order applies when the measuring budget can't hold all the combinations.